The owner of a commercial landscaping company asks his sales lead, Grace, how much business is going to close. A single number would hide how uncertain some deals are, so she wants to show an optimistic outcome, a realistic one and a pessimistic one.

Grace can use the `/forecast` command in the Sales plugin, available from the Claude marketplace. The command generates weighted sales forecasts with three scenarios: best, likely and worst. It takes either of two inputs. One is a CSV, a file of comma-separated values such as a spreadsheet export of her open deals. The other is a description of the pipeline, meaning the set of deals in progress, written out in her own words. No CRM connection is required, as each command in the plugin works standalone with web search and the user's input.